To learn whether an AI such as Claude can take over an analysis, begin by naming one task exactly and stating what it must deliver. Dig out older data for which you finished that same analysis, then try to recreate your results together with the AI. Go through its output methodically, mark where it falls short, adjust what and how you delegate, and repeat the trial. Claude Academy's Claude 101 course presents this sequence as the delegation diligence loop.